Two Compliance Access Keys land in the inbox of a developer who maintains a gym franchise's back-office console. One is restricted to a single Claude Enterprise organization. The other has no organization of its own. She wants one function that lists plugins with either key, and she wonders when to name the target organization.

On read calls to the Plugins API, which is part of the Admin API, the `organization_id` query parameter names the target, and the kind of key sets the rule. The restricted key reads its one organization and no other, so her console shouldn't offer an organization picker for it. The key with no organization must pass `organization_id` on every call, as a linked organization's UUID or its `org_`-prefixed ID. Both keys need the `read:compliance_org_data` scope, and the Compliance API has to be on.